The code execution tool on Claude Platform runs code in a sandboxed container. It handles two kinds of code: Python and Bash. One version identifier for the tool is `code_execution_20260120`. Alongside the `_20260209` and later versions of the web search and web fetch tools, an explicitly included code execution tool must be that version or later, because the Claude API rejects older code execution versions in that combination.